**Narrowing Gmail down to likely contracts**

Three conditions define a likely contract email in the contract-review skill of Anthropic's Small Business plugin: the message has an attachment, it matches one of the terms contract, agreement, NDA, MSA or SOW, and it is recent. The skill expresses these conditions as a single Gmail query:

```
Query: "has:attachment (contract OR agreement OR NDA OR MSA OR SOW) newer_than:14d"
```

Claude is instructed to run that string through the Gmail MCP connector, using the tool named `search_threads`.